**Q: Three background tasks finished at about the same time, and the Python Agent SDK gave me three results, two of them empty with zero turns. Did those tasks fail?**

That pattern is expected and comes from batching. When several background tasks finish close together, Claude Code can answer their notifications in one turn instead of one turn each. The SDK still yields one `ResultMessage` (the final result message) per notification, in order, and each has an `origin` whose `kind` is `"task-notification"`.

All but the last have `num_turns` set to `0` and an empty `result`. The last one carries the turn that answers all of them, so in your case the third message holds the response. Reading `origin` requires Python Agent SDK 0.2.137 or later.